**Retrospective: the per-turn model router we removed from our Claude API chat service**

*What we built.* To reduce spend, we added a router that sent easy turns of a conversation to a cheaper Claude model and hard turns to a stronger one. We had no eval (a scored set of test cases), and we had not yet tuned effort or budgets.

*What we overlooked.*

1. Changing models in the middle of a conversation cold-starts the prompt cache. Where the incoming model cannot read the thinking blocks that the previous model produced, the conversation also proceeds without that reasoning. Every design that moves one conversation between models carries both costs.
2. Our code sent one `thinking` configuration to both models. A cheaper tier may reject the configuration that the current code uses, and we had never confirmed which parameters and effort levels the cheaper model supports.
3. We started with the wrong lever. Model choice sets the ceiling on intelligence, so it belongs after the free wins (prompt caching, input, loop and output hygiene, batch processing) and after effort and budget tuning. With no eval, a model swap is the riskiest change available.

*What we do now.* The service picks a model when a conversation opens and keeps it until the conversation ends. Once an eval exists, we can explore model and effort together early, since an eval can reveal the case where a stronger model at lower effort costs less.

If we return to a two-model design, only two shapes have been measured to beat a single model: the advisor, in which a cheaper executor consults a frontier model on hard decisions, and the orchestrator, in which a frontier model plans and hands bulk work to cheaper workers. Either one is an architecture change and will be validated as such.